**I came across an Airwallex plugin in the Claude plugin marketplace. Is it just for sending payments?**

No, its listed scope is wider than payments. The plugin is made by Airwallex, and its entry in the Claude plugin marketplace describes it as an Airwallex CLI (command-line interface) plugin for Claude. It provides skills in six areas. Payments is the first, and the other five are billing, invoicing, beneficiary creation, card provisioning, and cashflow management. Someone looking for help with invoices, with adding a beneficiary, or with provisioning a card will therefore find those tasks named in the Airwallex plugin's description alongside payments.